"More models" is the entry in Claude's model selector that shows additional model options. As of October 29, 2026, Claude Haiku 4.5 can no longer be selected there by users on the Free, Pro, and Max plans. This holds in chat, Claude Cowork, and Claude Design. Team and Enterprise plans were not affected by the change.